Austin Lau, a growth marketer at Anthropic, had two working workflows one week after he decided to follow a colleague's guide to installing Claude Code. The first was a Figma plugin that generates ad creative variations with a single click. The second was a Google Ads copy workflow that helps him brainstorm and refine ad copy and then exports it to upload-ready CSV files. Anthropic's January 2026 article about his work states that what used to take 30 minutes per ad now takes 30 seconds.